**Q: I'd like a concrete story. What does the Claude monitoring agent do when a bad release hits production?**

Claude Academy's AI-native SDLC playbook walks through one. An insurer's portal shows claim status in a panel that caches each answer for 60 seconds. A release at 13:52 sets that cache to zero, so every page view reaches claims-core, an older system that allows 50 requests a second and starts refusing them.

At 14:00 the detection script reports a 5xx rate of 1.9% against a mean of 0.2%, more than three standard deviations (3σ) high. That tier holds the agent to two routes: a pull request or the pre-approved `rollback-deploy` runbook. Since a release went out minutes before the breach, it runs the runbook, then writes its findings as intent.md.